A remote user's video may not be ready at the moment that user joins a Zoom Video SDK session. For that reason, the Windows example `video-rendering.md` in the Zoom plugin (Anthropic's `knowledge-work-plugins` repository) marks a subscription made in the `onUserJoin` callback as wrong, with the comment "Video may not be ready yet!" The version it marks as correct waits for the video status to change. The example labels this its critical rule: subscriptions to remote video go in `onUserVideoStatusChanged`.